Connections to a Claude Code agent proxy destination, the server that a rule can send allowed outbound requests to, can involve certificates on both sides. The destination may have a certificate authority bundle for checking its server certificate, and a managed credential may be presented to it as the client certificate. The Compliance API's `ccr_agent_proxy_destination_created` activity answers both questions. Whether a bundle is configured appears as the boolean `custom_ca_configured`. The client credential's ID, for example "apc_01HX...", appears in `client_tls_credential_id`, an optional field left unset if none is presented.